Opus Growth, a plugin in the Claude marketplace for managing ads by chatting with AI, writes a report from a one-sentence request, according to its listing. The result is one PDF that combines ads data, Google Analytics 4 (GA4) data and Google Search Console data. The person who reads the PDF needs no account.